When Claude Tag read-only mode is off, a manual change wins over the value that a pipeline (scripts or Terraform calling the Claude Tag API) had set, and it stays until the pipeline sets that value again. Say the pipeline turned Claude off in a channel. A person can then turn Claude on for that channel in claude.ai, and the change stands. With the mode on, claude.ai refuses it. The Claude Tag API is a beta for Claude Enterprise organizations only.